**Two kinds of Claude organization**

Anthropic's Claude is administered through one of two kinds of organization, and the kind decides where an administrator works. A Claude Console organization exists for building with the Claude API. Its settings are in the Claude Console, at platform.claude.com/settings/organization. A Claude Enterprise organization exists for people who use Claude apps such as claude.ai, and it is run from Organization settings at claude.ai/admin-settings.

The contents of each follow from its purpose. An Enterprise organization holds members together with their chats, projects, and files. A Console organization holds members too, but alongside them sit service accounts (identities for programs), Developer API keys (credentials for calling Claude), and workspaces.

Above these two there can be a third layer. A company that has Claude Enterprise normally has a parent organization, a container for linked organizations. A linked organization may be of either kind, so one parent can hold an Enterprise organization for staff who chat with Claude and a Console organization for engineers who write API code. A parent is not required for API work: a Console organization can exist by itself.

Where a parent exists, certain settings live at that level. Single sign-on is configured on the parent and serves all the linked organizations. Some features follow a similar pattern. The Compliance API, for example, is enabled one time for the parent and then applies to each organization linked beneath it.